After tuning a card design in a browser tool, a product manager named Elliot needs to tell Claude what he chose. A list of forty raw settings would bury the two that he changed, and a reader who never saw the tool couldn't act on it.

The playground skill in Anthropic's claude-plugins-official repository sets rules for this text, which it calls the prompt output. A playground is a single HTML file with controls, a live preview and that prompt at the bottom. The prompt must be a natural-language instruction, not a value dump. It mentions only non-default choices. It includes enough context to act on without seeing the playground, and it updates live as the controls change. A copy button puts the prompt on the clipboard and shows brief "Copied!" feedback, after which Elliot pastes it into Claude.